A design review is coming up at a subtitle-editing software company. The proposal is a service that manages which GitHub repositories Claude works with from each team's Slack channels, and the reviewers have asked its author for a slide on what it won't be able to do.

The service would update Claude Tag Bundles, each holding a write access list and a read-only list, through the Claude Tag API (beta, Claude Enterprise organizations only). Four limits belong on the slide:

- The lists aren't a full audit. Even when both are empty, a Bundle can hold other access, such as to a personal account's repositories.
- Locking isn't possible. People can edit the lists in claude.ai even with manual changes limited, and the later change wins.
- Organizations with restricted changes, including ones that store data outside the US, can't add repositories.
- Some Bundles change only in claude.ai and must be edited there.